A warning from the `ant` CLI that it couldn't renew your Claude API access token has one remedy: run `ant auth login` again. Normally no manual step is needed, because an expired or nearly expired token is renewed before it is handed to you. That renewal happens every time one command runs, `ant auth print-credentials`, which cURL requests call inside their header option:

```bash
-H "Authorization: Bearer $(ant auth print-credentials --access-token)"
```